Three operational questions about Claude in Microsoft Foundry map to three Azure services. When you want to know how many API calls are being made, how slow they are, or how often they fail, look in Azure Monitor. For searching through logs of requests and responses, the tool is Azure Log Analytics. Watching current spending on Claude and projecting future spending is the job of Cost Management.